**Lab exercise: switching on citations for a museum label (Python SDK, Messages API)**

Goal: send Claude a short text, ask about it, and inspect the citations, which are pointers from Claude's claims to passages in your document.

*Part 1. Run the request.*

```python
import anthropic

client = anthropic.Anthropic()

label = {
    "type": "document",
    "source": {
        "type": "text",
        "media_type": "text/plain",
        "data": "The vase is made of clay. The handles were added later.",
    },
    "title": "Gallery label",
    "context": "Label text from room two.",
    "citations": {"enabled": True},
}
question = {"type": "text", "text": "What is the vase made of?"}

response = client.messages.create(
    model="claude-opus-5-6",
    max_tokens=1024,
    messages=[{"role": "user", "content": [label, question]}],
)
print(response)
```

Notice where things sit. The label's wording is in `"data"`, inside a `source` object whose `"type"` is `"text"` and whose `"media_type"` is `"text/plain"`. The `citations` switch is a sibling of `source`, `title` and `context`. The question is its own text block within the same user message.

*Part 2. Read the output.* Count the text blocks, since there may be several. Any one of them can carry a claim plus a list of supporting citations, each naming a specific location in the label. A program that reads only the first block can miss part of the answer.

*Part 3. Add a second label.* Give it `"citations": {"enabled": True}` too. The setting belongs to each document, and a request can't contain some documents with citations on and others with them off.

*Part 4. Change the model.* Every active Claude model supports citations, so try `claude-sonnet-5-5`, `claude-opus-5-5`, `claude-opus-4-8`, `claude-sonnet-4-6` or `claude-fable-5-1` in the `model` field.